Working with Zoom transcripts through the Cloud Recording API involves two endpoints, and the Zoom plugin's granular scopes reference (in Anthropic's knowledge-work-plugins repository) lists just two scope forms for each: a base granular OAuth scope and an `:admin` variant, with no `:master` version. Removing a meeting or webinar transcript is covered by `cloud_recording:delete:meeting_transcript`. Retrieving a meeting's transcript is covered by `cloud_recording:read:meeting_transcript`. The shared resource name in both is `meeting_transcript`.